The customer-managed key (CMEK) in a Claude Platform workspace with customer-owned storage has a different job from the bucket's key, and the same key must not be used for both. You create the CMEK in your key management service. It encrypts your data, and it is the key you attach to the workspace. The bucket's key is made along with the bucket, when you create the bucket and roles, and what it encrypts is the bucket.